**Runbook: preparing build images in eight languages**

A team that maintains build images for many stacks needs one install step per language for Claude Models on Google Cloud (Anthropic managed), the Claude API that Anthropic runs behind a Google Cloud project. The SDK client for this offering is in beta. It is called `AnthropicGoogleCloud`, with a different name in six languages.

**Python and TypeScript images.** Both supply `AnthropicGoogleCloud`. Python gets it through the `google_cloud` extra, and TypeScript through a dedicated package:

```bash
pip install -U "anthropic[google_cloud]"
npm install @anthropic-ai/google-cloud-sdk
```

**C# image.** Run `dotnet add package Anthropic.GoogleCloud`. Application code refers to `AnthropicGoogleCloudClient`.

**Go image.** Run `go get github.com/anthropics/anthropic-sdk-go/v2/googlecloud`. Programs create the client with `googlecloud.NewClient()`.

**PHP and Ruby images.** Each installs a Google authentication library beside the SDK. PHP runs `composer require anthropic-ai/sdk google/auth` and uses `Anthropic\GoogleCloud\Client`. Ruby runs `gem install anthropic googleauth` and uses `Anthropic::GoogleCloudClient`.

**Java image.** Two dependencies are required in either Gradle or Maven, and the class is `GoogleCloudBackend`. The Maven form is:

```xml
<dependency>
    <groupId>com.anthropic</groupId>
    <artifactId>anthropic-java</artifactId>
    <version>3.27.0</version>
</dependency>
<dependency>
    <groupId>com.anthropic</groupId>
    <artifactId>anthropic-java-google-cloud</artifactId>
    <version>3.27.0</version>
</dependency>
```

**Rust image.** The `anthropic` crate needs its `google-cloud` feature, and `tokio` is added alongside it with two features. The client type is `google_cloud::Client`.

```bash
cargo add anthropic --features google-cloud
cargo add tokio --features macros,rt-multi-thread
```

When reviewing an image, look for the piece that is easy to drop: the bracketed extra in Python, the second artifact in Java, the authentication package in PHP and Ruby, and the feature flag in Rust.